The `/kb-article` skill in Anthropic's customer-support plugin opens its workflow by having Claude parse the input for five things. Claude identifies the problem and the solution. It notes who is affected, by user type, plan level, or configuration, and whether the issue is one-off or recurring. It also picks the best-fitting article type from five options: how-to, troubleshooting, FAQ, known issue, or reference.